**Owner (Owner or Primary Owner) and engineer: division of work**

The Owner, meaning an Owner or Primary Owner, and the engineer who runs the stack begin a Claude Enterprise MCP tunnel compromise response together. The Owner starts with archiving the tunnel and handles every step that names the Owner. The engineer starts with saving the logs, takes the other steps, and runs the commands in each cluster and host. Past the log step, the engineer continues only for an archived tunnel; the check of each tunnel is the exception.